`Anthropic::Model::CLAUDE_OPUS_5_6` is a constant in the Claude Ruby SDK that names Claude Opus 5.6. It can be passed as the `model:` argument of `client.messages.create`, including in a request for structured outputs, where `output_config` supplies the class that defines the JSON schema of the response.

```ruby
class Output < Anthropic::BaseModel
  required :value, Float
end

message = client.messages.create(
  model: Anthropic::Model::CLAUDE_OPUS_5_6,
  max_tokens: 1024,
  messages: [{ role: "user", content: "give me a famous number" }],
  output_config: { format: Output }
)
```